# Design note: a preflight check before `query()` in the TypeScript Agent SDK

Our service runs two read-only checks before it starts an agent. Both use alpha functions.

```typescript
import { matchDeniedModels, resolveSettings } from "@anthropic-ai/claude-agent-sdk";

async function preflight(fallbacks: string[], deniedModels: string[]) {
  const { effective, provenance } = await resolveSettings({
    cwd: "/path/to/project",
    settingSources: ["user", "project", "local"],
  });
  console.log(effective.cleanupPeriodDays, provenance.cleanupPeriodDays?.source);

  const { denied, warnings } = await matchDeniedModels(fallbacks, deniedModels);
  console.log(warnings);

  return {
    fallbackModel: fallbacks.filter((_, i) => !denied[i]).join(","),
    effort: "high" as const,
  };
}
```

**Settings.** Reading a key from `effective` gives its merged value, and the same key in `provenance` tells us which settings source controls it. We treat `undefined` in both as normal, since that is the result when no settings file sets `cleanupPeriodDays`.

**Fallbacks.** The `fallbackModel` option is a string naming the model to use if the primary model fails, and it accepts a comma-separated list. We drop candidates that `matchDeniedModels()` marks `true`, meaning an entry in the `deniedModels` list blocks them. The function requires Agent SDK v0.3.323 or later. Survivors aren't guaranteed to be allowed, because Claude Code checks aliases and model overrides as well. We log `warnings`, which reports ignored input and entries that block more or less than they seem to.

**Effort.** The `effort` option defaults to `undefined` and takes `'low'`, `'medium'`, `'high'`, `'xhigh'` or `'max'`. It sets how much effort Claude puts into its response and works with adaptive thinking to guide thinking depth.